For a Claude Managed Agents (beta) agent to consult another model mid-turn, it needs an advisor, which Amazon Bedrock does not offer. On the `multiagent_20261001` type, the roster is the wrong home for it: `subagents.predefined_agents` never carries an entry of the form `{"type": "advisor"}`. The advisor has a dedicated member, named `advisor`, in the agent's `multiagent` block. It is written as follows, the dots standing for the chosen model:

```text
advisor: {"type": "enabled", "model": ...}
```